**Why `~/.claude/CLAUDE.md` and `~/.claude/rules` stopped loading in Claude Code**

When your personal `CLAUDE.md` and rules under `~/.claude` no longer take effect and Claude Code shows a warning such as `~/.claude/CLAUDE.md no longer loads`, the cause is that `CLAUDE_CONFIG_DIR` is set. The rules come back once the `rules` folder in that config directory is a symlink pointing to `~/.claude/rules`. The instructions come back once that directory's own `CLAUDE.md` contains the reference below.

```text
@~/.claude/CLAUDE.md
```